**We've got a huge pile of logged conversations from our Claude app. Is there any downside to dumping all of them into the eval?**

The downside is review. Before an eval of a Claude-powered application is trusted, the app's owner should read the inputs and approve them as representative of real traffic. Once a set runs well past a hundred cases, people don't actually read them all, and the approval stops meaning anything. For a first eval, fifteen to a hundred inputs keeps a full read realistic. If you do need a big set, split the review in two. Have a person read a stratified sample, meaning cases drawn from each category of input, and rely on programmatic checks to cover the remaining cases.